**I always use `--reuse-values` with `helm upgrade` so I don't lose settings. Any reason not to do that for the Claude Enterprise MCP tunnel?**

Yes. With `--reuse-values`, Helm can keep a route that you deleted, so the removal may not reach the running tunnel. Pass the complete `values.yaml` file instead:

```bash
helm upgrade mcp-tunnel \
  oci://us-docker.pkg.dev/anthropic-public-registry/charts/tunnel:<chart-version>@<chart-digest> \
  -n mcp-tunnel \
  -f values.yaml
```

Make every edit, including route deletions, in `values.yaml`, and supply the whole file rather than only the changed part. Fill in the chart version and digest that you recorded. If you upgraded with `--reuse-values` and a deleted route is still present, that flag is a likely cause.